An agency runs a product-description writer for online shops, and some clients insist on the exact Sonnet release that they approved: one wants 5.5, one wants 5, one wants 4.6. The developer needs a lookup from each client's wording to a valid identifier.

The Claude API gives every one of these versions its own model ID. Claude Sonnet 5.5 is `claude-sonnet-5-5`, Claude Sonnet 5 is `claude-sonnet-5`, and Claude Sonnet 4.6 is `claude-sonnet-4-6`. In Python:

```python
SONNET_IDS = {
    "sonnet 5.5": "claude-sonnet-5-5",
    "sonnet 5":   "claude-sonnet-5",
    "sonnet 4.6": "claude-sonnet-4-6",
    "sonnet":     "claude-sonnet-5-6",
}
```

The final row covers clients who name no version, for whom the default is Claude Sonnet 5.6. A fixed table is safer than building the strings, because incorrect IDs cause API errors.